**Q: I'm the admin rolling out Claude Code next week. Is there something ready-made for the questions developers will throw at me in Slack?**

Yes. Anthropic publishes a Claude Code communications kit on the Claude Help Center, and Part 3 of it is a quick reference built for that situation. It contains one-line Slack replies to the questions developers ask most, a set of prompt templates for everyday tasks such as fixing bugs and opening PRs, and a directory of links. One caution before you paste anything: Claude Code ships frequently, so check version-specific details against code.claude.com/docs before you distribute them internally. Treat the material as draft copy, too, and replace the bracketed placeholders like [file] and [module] with names from your own codebase.